**Q: My employer uses GitHub Enterprise Cloud with managed accounts, and I also have a personal GitHub login. Does it matter which one I'm signed in to when I connect GitHub to Claude?**

It does. If your organization uses GitHub Enterprise Cloud with Enterprise Managed Users (EMU), connect GitHub to Claude while you're signed in with your managed account, not the personal one. You also need an active single sign-on (SSO) session at the time you connect, so check both conditions before starting.

An organization owner can verify the GitHub side as well, by checking the Claude app under Settings > Third-party Access > GitHub Apps in the GitHub organization for repository access and pending permission requests.